Seven hours is the default ceiling on a single agent session in the Long-Horizon Coding Agent Demo (anthropics/riv2025-long-horizon-coding-agent-demo, archived), and 300 seconds is the default gap both between commit pushes and between screenshot captures. The session limit comes from `SESSION_DURATION_HOURS`, set to `7.0`. The push cadence comes from `PUSH_INTERVAL_SECONDS` and the screenshot cadence from `SCREENSHOT_INTERVAL_SECONDS`, both set to `300`.